Memory activities caused by Anthropic's bulk migration off the legacy memory experience can show two different actors in the Compliance API Activity Feed. Entries recorded before the September 28, 2026 change name the memory's owner through a `user_actor`, and they were never relabeled. Entries recorded after it attribute the work to a `system_actor` whose `service` is `memory-migration`.